A studio building an interactive fiction game wants players to stay in one story chat for weeks. Its homemade script trims old scenes by hand, and the lead developer wants to know the status of the built-in alternative before swapping it in.

The alternative is threshold compaction, where the Claude API summarizes older context automatically, inside an ordinary request, once input tokens reach a threshold. Two status facts apply. First, it is in beta and available on select models only, among them Claude Opus 5.6 and Claude Sonnet 5.6 on the Claude API; Messages API requests need the `compact-2026-01-12` beta header. Second, it is eligible for zero data retention, with restrictions applying to Covered Models. Compaction results are returned in the API response and round-tripped statelessly. The studio should confirm that its model is supported on its chosen platform, since the model lists differ between platforms.